**Telling Claude Code which gateway and identity provider to use**

For company-account sign-in to an LLM gateway, Claude Code (v2.1.347 or later) needs the gateway's address and details of the identity provider client. The address goes in `env` as `ANTHROPIC_BASE_URL` within `managed-settings.json`, and the provider details go in an object called `inferenceIdpOidc`. With Microsoft Entra ID there is no `redirectPort`:

```json
{
  "env": {
    "ANTHROPIC_BASE_URL": "https://llm-gateway.example.com"
  },
  "inferenceIdpOidc": {
    "clientId": "YOUR_CLIENT_ID",
    "issuer": "https://login.microsoftonline.com/YOUR_TENANT_ID/v2.0"
  }
}
```

An Okta setup uses an issuer like `https://YOUR_ORG.okta.com` and adds a port, such as `"redirectPort": 53180`.